Some Claude API failures will match none of the specific cases that a TypeScript handler lists, and they still deserve a useful log line with a status and a message. A closing branch can provide one by testing for the class that the SDK's other exception classes extend, `Anthropic.APIError`, which has a typed `status` field. Its position is fixed by inheritance: placed earlier, it would also capture the narrower errors, so those are tested ahead of it.

```typescript
function logFailure(error: unknown) {
  if (error instanceof Anthropic.BadRequestError) {
    console.error("Bad request:", error.message);
  } else if (error instanceof Anthropic.APIError) {
    console.error(error.status, error.message); // last
  }
}
```